A grant writer at a nonprofit uses AI most days, but her drafts come out usable only some of the time. She retypes the same instructions for each recurring report and does every step by hand. She wants to know what would raise her hit rate.

Claude Academy's tutorial "Building AI-fluent organizations" calls that hit rate task success: how often a task done with AI comes out right. It is how a person's ability to complete complex tasks with AI becomes visible. The tutorial names three things that raise task success as a person learns them: managing context, using skills for repeatable tasks, and automating the right things.

Her recurring reports are repeatable tasks, so using a skill for them fits. She can also work on the context she gives the AI and decide which steps are the right ones to automate.